**Can a memory update check for changes first, say by version ID?**

*Experienced with ETags and version checks. My script edits memories in a Claude Managed Agents memory store that live agent sessions also write to. Can I make the write conditional on a `memver_...` ID?*

Conditional writes exist, but they are keyed on a content hash. For memory stores (public beta), `client.beta.memory_stores.memories.update` in the Python SDK accepts a `precondition` for optimistic concurrency, and `content_sha256` is the only supported type. Version IDs aren't an option.

The flow is read, modify, write back. Read the memory, keep its `content_sha256`, prepare the new text, and send that hash in the `precondition` of the update. If a concurrent writer changed the content in between, the API returns `409` with `memory_precondition_failed_error`, so you don't clobber that writer's change.